**A launch script with its steps upside down**

A podcast producer drafts a Python script to have Claude tidy episode transcripts. Her first line starts the job, and she plans to describe the assistant afterwards. Claude Managed Agents needs the reverse order. A session, meaning one run of work, needs an agent that already exists, because the agent is the object holding `model`, `system` and `tools`. The first step is always `client.beta.agents.create`, and `client.beta.sessions.create` follows.

```python
import anthropic

client = anthropic.Anthropic()

agent = client.beta.agents.create(
    name="Transcript Tidier",
    model="claude-opus-5-6",
    tools=[
        {
            "type": "agent_toolset_20260401",
            "default_config": {"enabled": True, "permission_policy": {"type": "auto"}},
            "configs": [
                {"name": "web_fetch", "enabled": False},
                {"name": "web_search", "enabled": False},
            ],
        },
    ],
)

session = client.beta.sessions.create(
    agent=agent.id,
    environment_id=environment.id,
    async_tools={"type": "enabled"},
)
```

Here `environment` is the result of an earlier `client.beta.environments.create` call. Agents persist, so she creates this one during setup and keeps its ID for later episodes.